Code that displays Claude API citations from a mix of PDFs and plain text meets two sets of position fields. PDF passages come with `start_page_number`, counted from 1, and `end_page_number`; plain text passages come with `start_char_index`, counted from 0, and `end_char_index`. Neither end value is included in the range. The citation's `type` tells them apart: `page_location` for PDF, `char_location` for plain text. This PDF citation covers page 1 only:

```json
{
  "type": "page_location",
  "cited_text": "The exact text being cited",
  "document_index": 0,
  "document_title": "Document Title",
  "start_page_number": 1,
  "end_page_number": 2
}
```